**The name field of a Claude skill**

The name is the identifier of a Claude skill, a set of custom instructions kept in a SKILL.md file. Anthropic's guide to creating Skills says the name should be straightforward and descriptive, and kept short and clear. For format, it says to use lowercase letters with hyphens. Its two examples are:

```
pdf-editor
brand-guidelines
```